Five minutes after the last stored response is when to expect expiry, and 1 hour after last use is the latest point at which the Claude API deletes the thread. These limits belong to message threads, a beta feature. With threads, the API holds the conversation and follow-up requests carry just the new messages, unlike the stateless default of the Messages API. Because a thread is best-effort, a user who returns after a long pause may find it gone, so the application keeps its own copy of the conversation.